**Deciding whether the diff review template fits**

The playground skill in the playground plugin (anthropics/claude-plugins-official) includes a template at `plugins/playground/skills/playground/templates/diff-review.md`. Choose it when the playground is about reviewing code diffs, whether git commits, pull requests or other code changes, and the user will give feedback by commenting line by line.

Match the job against the template's example topics:

- If one commit needs feedback, build a git commit review: a single commit diff with line comments.
- If several commits are involved, build a pull request review with both file-level and line-level comments.
- If code has been refactored, build a code diff comparison of before and after.
- If a merge conflict must be resolved, show both versions with annotations.
- If the goal is a security review, build a code audit with findings per line.

When the viewer is for a specific commit, fill it with real data. Run the command below, parse its output into `diffData` (the template's array of files, hunks and lines), and include the commit metadata in the header section.

```
git show <commit> --format="%H%n%s%n%an%n%ad" -p
```

The template also lists four interactive features to build in. Hovering over a line shows a "Click to comment" tooltip. Lines with saved comments carry a 💬 badge. Copying triggers a toast notification reading "Copied to clipboard!". Comments that were saved earlier can be edited.